**Will quitting throw away my experiment?**

Ingrid, a game developer, tries ideas in Claude Code sessions started with `claude -w`, each of which gets a worktree, a fresh checkout of her repository. She avoids quitting those sessions because she fears losing half-finished physics code, yet she also dislikes the thought of empty folders piling up.

Claude Code's exit behavior covers both worries. When she exits an unnamed worktree session, Claude Code can remove a worktree that it created with git, provided `git status` is clean and there are no new commits. If either condition fails, because changes are uncommitted or commits were added, Claude Code asks first. It also asks first when the session was named with `-n` or `/rename`. One exception is a scripted `claude -p --worktree` run, which exits without asking and leaves the cleanup to her.